To check file writes against project coding standards before they happen, and to run `cat` on a project context file when a session begins, a Cowork plugin can register two hooks. Anthropic's create-cowork-plugin skill (knowledge-work-plugins repository) does exactly this in its example. The first sits under `PreToolUse` with matcher `"Write|Edit"` and is a prompt hook with timeout 30. The second sits under `SessionStart` with an empty matcher and timeout 10:

```json
{
  "type": "command",
  "command": "cat ${CLAUDE_PLUGIN_ROOT}/context/project-context.md",
  "timeout": 10
}
```

Event names serve as top-level keys, each mapping to an array of `matcher`/`hooks` entries, in the file `hooks/hooks.json`.